A plant user who pastes an API key into the chat while setting up connectors is meant to be told, in plain terms, to rotate it. The reply must not echo the key in whole or in part; it speaks of "the token you pasted" throughout, including in the rotation advice. Credentials, API keys and client secrets belong in the plugin-side connector settings and are never to be accepted in conversation. That rule comes from the config profile contract of the `onboarding` skill in the Claude for Manufacturing plugin.